# Answering the sandbox in Claude Code

Claude Code's sandbox can block a site or a command and then prompt you about it. The releases of December 18 and December 21, 2026 changed where blocks are reported, how you respond to them and how configuration mistakes come to light.

**Where blocks appear.** Before version 2.1.354 (December 21, 2026), a "Sandbox blocked" line sat above the input. That release removed it. Blocked sites moved to a spot under the command that was blocked, next to their cause. For background commands, the notice that the command ended gives the number of blocked sites.

**How you answer.** Version 2.1.353 (December 18, 2026) introduced the shortcut `ctrl+x d`, which denies a blocked site or command and goes on to the next prompt. It suits a moment when several prompts are waiting and you intend to refuse the current one. Three days later, version 2.1.354 improved sandbox permission prompts in fullscreen mode: a choice could then be clicked, and pressing its keys continued to work.

**When the settings are the problem.** Version 2.1.353 gave `claude doctor` two new warnings on macOS and Linux. The first flags Windows-style sandbox paths in your own settings. The second flags a managed `sandbox.enabled: false` that turns off your own sandbox setting. If you enabled the sandbox on a Mac or Linux machine and it doesn't appear to be active, run:

```
claude doctor
```